Auto-reload, the setting that automatically buys more Claude usage credits when the balance falls below a chosen threshold, is only available on the web. Usage credits pay for Claude use beyond the included limits of a Pro, Max, or Ultra plan. The Claude mobile apps support two other tasks where in-app purchases are available: buying usage credits and setting a spend limit.